**Q: I track usage per product in Claude for Government analytics. Where do Claude Desktop's automatic chat titles get counted? I've always seen that kind of background traffic under Claude Code.**

It moved. Claude for Government release 2026.11.10.1 changed the **By product** table on the Analytics page, and the Organization Analytics connector, to count Claude Desktop's automatic chat titles and similar background requests under Claude Desktop, not Claude Code. Earlier usage kept its original product and was not relabeled. When you compare a period before that release with a period after it, these background requests sit under Claude Code in the older data and under Claude Desktop in the newer data.